**Q: I thought a 100% conformance score meant an MCP SDK passes literally every test in the suite. Our team disagrees with one test, so are we locked out of Tier 1?**

Not necessarily, because the pass rate for a Model Context Protocol (MCP) SDK counts only applicable required tests for the specification version that the SDK targets. Four groups are left out of the calculation:

- tests marked as pending or skipped
- tests for experimental features
- legacy backward-compatibility tests, unless the SDK claims legacy support
- tests labeled `disputed` in the conformance repository, until the dispute is resolved

Disagreement alone doesn't exclude a test: the exclusion applies when it carries the `disputed` label, and it lasts only while the dispute is open.